The `agent-graphs` skill, included in the LaunchDarkly plugin for Claude, creates and manages agent graphs. An agent graph is a directed graph of configs connected by edges that carry handoff logic. The skill's description says to use it when building multi-agent workflows in which configs route to each other.